Someone who has to pick the right AWS database for a workload, design a schema, run queries or handle a migration can find a plugin for those tasks in the Claude plugin marketplace on claude.com. According to the plugin's own listing, it supplies expert guidance on databases, and the scope it states is the AWS database portfolio. The plugin is named Databases on AWS.